`validate_tool_calls` is an optional boolean or null on the `inference_hooks_config_updated` activity in the Claude Compliance API (`GET /v1/compliance/activities`). When it is on, tool calls the model requests are also sent to the organization's Inference hooks endpoint before they run, and the verdict is applied as it is for prompts. Null means tool calls are not validated: either nothing has been saved for the setting, as in a configuration created before it became available, or it is not yet available to the organization. A configuration created once the setting is available starts with it on by default.